Writing an onboarding checklist for an online language school, a platform engineer got stuck on one line: "Give your service its proof of identity for Claude." The essay grader, the chat tutor and the billing-email drafter run in three different environments, so a single instruction is wrong for two of them.

All three can use Workload Identity Federation (WIF), which authenticates workloads to the Claude API with short-lived identity tokens from the school's own identity providers. The identity presented depends on the provider:

| Service | Provider | Identity presented |
|---|---|---|
| Essay grader on bare-metal hosts | SPIFFE or SPIRE | JWT-SVID |
| Chat tutor | Self-managed Kubernetes cluster without SPIRE | Projected service account token |
| Email drafter | Okta | Service application identity |

A JWT-SVID is a signed JSON Web Token whose `sub` is the workload's SPIFFE ID. For the grader, Anthropic also requires `iss` and `iat`, which the JWT-SVID spec does not mandate.